**Avoiding SSH host key errors for a public marketplace**

Suppose a plugin marketplace clone in Claude Code stops with `SSH host key is not in your known_hosts file`. A marketplace is the catalog Claude Code installs plugins from, and SSH clones of one require the host's key to be accepted first. When the repository is public, you can skip that requirement by leaving SSH out of the process. Add the marketplace again, this time giving its `https://` URL.